Marcus manages an engineering budget, and one of his teams plans to start many automated test runs by asking Claude. He wants to know what those runs will draw on before he approves the plan.

The team is using the MCPJam connector, which connects Claude to MCPJam projects for testing MCP servers. Evaluation runs launched through it consume the organization's MCPJam credits or its configured provider keys. The resources used belong to the organization, even though a single engineer starts the run from Claude. Marcus should therefore look at two places when planning: the organization's MCPJam credits and any provider keys that it has configured. The connector's tool list also includes `cancel_eval_run`, alongside the other tools for evaluation runs.